# Capacity planning for long sessions in self-hosted Claude Managed Agents 0.20.0

Long-running sessions accumulate events, context, tool results, and files. Before upgrading self-hosted Claude Managed Agents to 0.20.0, size each of the four.

**Event history (from 0.16.0 or earlier).** As a yardstick, 10,000 turns occupy about 140 MB of events. A session holding hundreds of megabytes can end permanently after the upgrade. To prevent that, raise `limits.max_event_read_bytes` above the session's size and give the server more memory.

**Context (from 0.17.0 or earlier).** If your model gateway, proxy, or inference provider refuses compaction requests, long sessions fail. The remedy is `compaction.summary_triggers`: list each model ID there with a token count of 60% of its context window. For illustration, a window of 200,000 tokens would give 120,000. Compute the figure separately for each model.

**MCP results (from 0.16.0 or earlier).** The old limit on a stored result from an MCP server was 100 KiB, whereas 0.20.0 servers can face results of up to 8 MiB. Hold the old limit at first by setting `mcp.max_result_bytes` to `102400`, since a larger result can end its session for good after a rollback. Delete the setting once you're sure that you'll stay on 0.20.0 and server memory can handle 8 MiB results.

**Workspace disk (Docker Compose, from 0.16.0 or earlier).** A session's `/workspace` usually stays for 7 idle days, so disk must cover idle sessions as well as active ones. If space is tight, set `CMA_SANDBOX_WORKSPACE_KEEP` in `.env` to something shorter, such as `3d`.